# Worked example: comparing a request and its response on Amazon Bedrock

This example follows one message through the beta Send Events endpoint of Claude Managed Agents on Amazon Bedrock, POST `/anthropic/v1/sessions/{session_id}/events`, to show what the client writes and what comes back.

The client sends a JSON body whose `events` array has one entry, a `user.message` with a text block:

```json
{"events": [{"type": "user.message", "content": [{"type": "text", "text": "Summarize claim 2291."}]}]}
```

The 200 response looks like this:

```json
{
  "data": [
    {
      "id": "sevt_011CZkZGPp1iBcp4kaQSihUm",
      "content": [
        {
          "text": "Summarize claim 2291.",
          "type": "text"
        }
      ],
      "sent_by": {
        "arn": "arn:aws:iam::111122223333:role/ExampleRole",
        "role_id": "AROAEXAMPLEID",
        "type": "role_actor"
      },
      "type": "user.message",
      "processed_at": "2026-03-15T10:00:00Z"
    }
  ]
}
```

Two fields match the request: `type` is still `user.message`, and `content` repeats the text block. Note that the array is called `events` on the way in and `data` on the way out.

Three fields are new. The `id`, `sevt_011CZkZGPp1iBcp4kaQSihUm`, begins with the prefix `sevt_`. The `processed_at` field is a timestamp, `2026-03-15T10:00:00Z` in this case. The `sent_by` field is a nested object.

Inside `sent_by`, the value `"type": "role_actor"` goes with an AWS IAM role, which the other two fields identify. The `arn` is the role's Amazon Resource Name, `arn:aws:iam::111122223333:role/ExampleRole`, and `role_id` is its ID, `AROAEXAMPLEID`.

No summary of claim 2291 appears in this body, because `data` lists the events that the client successfully sent.